A tool definition for Claude is a dictionary with three keys: `name`, `description` and `input_schema`. The `input_schema` has `"type": "object"`, a `properties` mapping that describes each argument, and a `required` list of mandatory arguments. The Claude Cookbook "Tool choice" notebook defines a mock search tool this way in Python. It is a demonstration only and does not actually search the web.

```python
web_search_tool = {
    "name": "web_search",
    "description": "A tool to retrieve up to date information on a given topic by searching the web",
    "input_schema": {
        "type": "object",
        "properties": {
            "topic": {"type": "string", "description": "The topic to search the web for"},
        },
        "required": ["topic"],
    },
}
```